Developers who want Claude's output to arrive piece by piece don't have to pick a particular model to get it, since all models offer this. The Messages API supports it on Microsoft Foundry, on both the Google managed and Anthropic managed forms of Claude Models on Google Cloud, on Claude Platform on AWS, on Amazon Bedrock, and on the Claude API. Bedrock's `bedrock-runtime` endpoint supports it too, though not as plain server-sent events. The feature is called message streaming.